The escalation-flagger skill, part of the commercial-legal plugin in Anthropic's claude-for-legal repository, instructs Claude to name a specific approver for a contract issue. The approver must be a person or role drawn from the team's practice profile at `~/.claude/plugins/config/claude-for-legal/commercial-legal/CLAUDE.md`; a vague "escalate to legal leadership" is ruled out. Where the profile's escalation matrix names nobody for the situation, Claude is told to say so in these terms: "The escalation matrix doesn't cover [situation]. Suggest asking [GC name] who owns this." GC stands for general counsel.